Your production service already reaches the Claude API with its Idira Secure Workload Access (SWA) identity, and now a staging worker needs access that differs from it. Give the worker its own Anthropic service account, the identity it will act as, along with its own Workload Identity Federation rule that matches the worker's SPIFFE ID. Both have to be new. This follows the scoping guideline of using one rule for each Anthropic service account, which helps limit which workloads get access.